On a small kiosk screen, a plant-nursery app shows past care-advice jobs one card at a time, with swipes in both directions. Its Python backend needs to move forward and back through one agent's history.

The Python SDK pages through Claude Managed Agents (beta) sessions with cursors passed as `page`:

```python
first_page = client.beta.sessions.list(limit=1, agent_id=agent.id)

second_page = client.beta.sessions.list(
    limit=1, agent_id=agent.id, page=first_page.next_page
)
for listed_session in second_page.data:
    print(f"{listed_session.id}: {listed_session.status}")

previous_page = client.beta.sessions.list(
    limit=1, agent_id=agent.id, page=second_page.prev_page
)
```

Here `limit=1` gives one session per page, and the sessions sit in the page's `.data`. A swipe forward sends `next_page`, and a swipe back sends `prev_page`. Because `prev_page` is `None` on the first page and `next_page` is `None` on the last, the app knows when to disable a direction. A job that only moves forward, such as a nightly export, can iterate over the page object directly.